**Q: Origin plugin for Claude: what would a team actually use it for?**

The Origin plugin's listing in the Claude marketplace names four uses. A team can investigate suspicious sessions, audit AI usage for compliance, hunt shadow AI (AI tools in use without an organization's approval), or build adoption reports. All four concern what AI agents are doing across an organization's endpoint fleet, which Origin Analytics exposes to Claude by connecting it to live endpoint telemetry. The listing presents this as work done without leaving Claude, by asking questions in plain English.